**Q: What should I have ready when I customize a Claude plugin? Just a list of our software?**

Tools are one of three inputs:

- **Your tools.** Naming them maps each of the plugin's skills to the right connector.
- **How your team works.** These are the defaults and standards a new teammate would need: what you call things, what counts as done, and when something gets escalated.
- **Reference documents.** Point Claude at finished work, such as last quarter's close package, a brand guide, a redline that landed, or your memo template.

Claude reads the reference documents and writes the relevant patterns into the plugin's skills, so future output matches your formats. In the customize session Claude asks about tools and leaves room for anything else, which is where you describe how your team actually works.